# Welcome note for a Python developer joining a Claude Platform on AWS project

You already know the first-party Claude API, so most of this service will look familiar. Claude Platform on AWS, which Anthropic operates and AWS bills, exposes the same endpoints. Three things change: the base URL, the way requests authenticate, and a header named `anthropic-workspace-id` that says which workspace a request targets. Inference and resource calls (Messages API, Models API, Files API, Claude Managed Agents) must carry that header, while Admin API calls can go without it.

Our Python client is `AnthropicAWS`, which is in beta. Export `AWS_REGION` and `ANTHROPIC_AWS_WORKSPACE_ID`, then run this:

```python
from anthropic import AnthropicAWS

client = AnthropicAWS()

message = client.messages.create(
    model="claude-opus-5-6",
    max_tokens=1024,
    messages=[{"role": "user", "content": "Hello!"}],
)
print(message)
```

The empty constructor works because both values come from the environment. Passing `aws_region` or `workspace_id` overrides them. Expect an error when no workspace ID can be found, or when a region is needed and none turns up. Any organization that has a Zero Data Retention (ZDR) arrangement should confirm it covers Claude Opus 5.6 before sending that model a request.

Your existing habits carry over. SSE streaming, batch processing, the Files API, every tool use capability, and the code execution tool (which runs in Anthropic's managed sandbox) are available. Agent Skills, pre-built or custom, go in `container.skills`, and the pre-built PowerPoint, Excel, Word and PDF Skills need no extra setup.

When you are asked to move a project to a newer model, Claude Code can migrate the code. Enter `/claude-api migrate this project to the latest Claude Opus model`.